Getting just the matching parts of a public web page, instead of the entire page, is done by supplying a query together with the page's URL. Only the sections that match the query come back. The tool that offers this is Page2AI, the plugin in the Claude marketplace whose job is converting web pages to clean Markdown for use as LLM context.